The `prefix_diff.py` script, written in Python, takes a capture of one Claude API conversation (a `.jsonl` file with one request body per line, in send order) and compares each request with the next. Its job is to find edits to content already sent, because on models with preserved thinking (Claude Fable 5.1 and 5.2, Claude Mythos 5.1 and 5.2, Opus 5.5+, Sonnet 5.5+, Claude Haiku 5.5) such an edit invalidates every replayed `thinking` block after it.

```text
python3 shared/preserved-thinking-migration/prefix_diff.py captures/conversation-0001.jsonl
```